**Acting on one skill version from Go**

The path for a single skill version, /v1/skills/{skill_id}/versions/{version}, holds two identifiers, yet the Anthropic Go SDK's beta methods for it accept only one as a positional argument: the version string. To retrieve the version (GET, giving `*anthropic.BetaSkillVersion`), call `client.Beta.Skills.Versions.Get`. To remove it (DELETE, giving `*anthropic.BetaDeletedSkillVersion`), call `client.Beta.Skills.Versions.Delete`. The same order of context, version and params struct applies to `Download`, whose struct is `BetaSkillVersionDownloadParams`.

```go
// getParams: anthropic.BetaSkillVersionGetParams
v, err := client.Beta.Skills.Versions.Get(ctx, version, getParams)

// deleteParams: anthropic.BetaSkillVersionDeleteParams
gone, err := client.Beta.Skills.Versions.Delete(ctx, version, deleteParams)
```